**Q: What does it mean for a Claude Code permission prompt to have "no category"? I assumed every prompt got one.**

The term belongs to Claude Code's OpenTelemetry event `claude_code.safety_event`, whose `category` attribute names the check or outcome, such as `"permission_rule"` or `"hook"`. A prompt has no category when none of those values names its check. An example is the prompt that `default` mode shows for an edit inside your working directory.

The distinction affects what gets recorded. A call approved at such a prompt has no safety event for the approval, so check its `tool_decision` event. Someone declining or dismissing such a prompt shows up as `"user_rejected"`.

All of this concerns Claude Code v2.1.307 through v2.1.311. Versions from v2.1.312 on don't send safety events.